Two things bother an operations engineer who supervises a fleet of build workers. He wants each worker's network filter to stop when his supervisor program lets go of it, and in his first trial every attempt to open a tunnel for encrypted traffic was turned away.

Both are settled by flags of `srt-proxy`, the standalone HTTP proxy of Anthropic's Sandbox Runtime (srt), which takes its resources as file descriptors inherited from the host program that starts it. `--lifeline-fd <fd>` is the read end of a pipe the host holds, and when that pipe ends, the proxy shuts down. `--ca-fd <fd>` supplies the certificate authority (CA) used for TLS termination, as a PEM private key and certificate, which the proxy reads to EOF. Without `--ca-fd`, every CONNECT request is refused, which explains his trial.

```sh
srt-proxy --lifeline-fd 3 --listen-fd 4 --decider-fd 5 --ca-fd 6
```